A warehouse software developer, Sun-woo, ships a small program that reads stock counts and must run on each supervisor's own machine. He isn't sure how to point Claude Desktop on 3P at the copy inside his add-on's folder, and one entry that reads a per-user setting never starts.

His program is a local MCP server, declared in the `.mcp.json` of a plugin in the organization plugins directory (`org-plugins/`). A local entry sets `command`, with optional `args` and `env`. The `command` is either a program name on `PATH` or an absolute path, and `${CLAUDE_PLUGIN_ROOT}` stands for the plugin's directory under `org-plugins/`:

```json
{
  "mcpServers": {
    "stock-counts": { "command": "${CLAUDE_PLUGIN_ROOT}/stock-server" }
  }
}
```

The entry that never starts references `${user_config.<key>}`. Claude Desktop skips any local entry that does, so Sun-woo removes that reference.